React 18 is the version to use with Zoom's prebuilt web video interface, and neither React 17 nor React 19 should take its place, according to the must-remember rules in the Zoom plugin's `ui-toolkit/web` skill. The same list makes importing the CSS file an "always" rule. Elsewhere the skill notes that React support varies by toolkit version, with React 18 commonly required, so peer dependencies are worth checking. The library these rules apply to is the Zoom Video SDK UI Toolkit.